Tomasz administers a Claude apps gateway with two providers behind it, Vertex and Foundry. He wants each provider to receive only the models he picked for it. His current safeguard is a spreadsheet, which does nothing when a request is rerouted to the other provider after a failure.

Claude Code 2.1.295 (October 8, 2026) added an optional `models` list to every Claude apps gateway upstream, meaning each provider to which the gateway sends requests. When Tomasz gives an upstream a `models` list, only the listed models are sent there. The restriction holds on failover too, so a rerouted request for an unlisted model does not go to that upstream.

An entry may contain one `*`, which acts as a wildcard and lets a single entry match several model names. The list is optional, so he adds it only where he wants the restriction.